A software team lead notices that her developers now produce code in a fraction of the time, yet features aren't reaching customers any faster. She wonders where her attention should go next.

Scott Wu, CEO of Cognition, the company that makes the AI software engineer Devin, addressed this shift in a Q&A with Anthropic. Asked how Cognition thinks about its focus as AI makes coding easier, he said that once writing the code gets so much easier, "you actually start thinking about all the other parts of the process and how to really optimize this."

Applied to the team lead, Wu's observation suggests looking past the typing of code. When that step stops being the hard part, the remaining stages of the software process become the place to look for improvements.